**How to keep the last two turns when compacting, with the Anthropic Python SDK**

This loop uses keep-tail compaction, a beta Claude API technique that summarizes older turns and keeps recent ones verbatim, with Claude Opus 5.6.

```python
import anthropic

client = anthropic.Anthropic()
COMPACT_AT_TOKENS = 2000
SYSTEM = "You help design a recipe app's data model. Keep answers short."
KEEP_TURNS = 2
QUESTIONS = [
    "What are the main entities in the data model?",
    "Which fields should Recipe have?",
    "Which fields should Ingredient have?",
    "Which fields should Step have?",
]

history = []
for turn, question in enumerate(QUESTIONS, start=1):
    history.append({"role": "user", "content": question})
    response = client.beta.messages.create(
        model="claude-opus-5-6",
        max_tokens=8192,
        system=SYSTEM,
        betas=["compact-2026-09-04"],
        messages=history,
    )
    history.append({"role": "assistant", "content": response.content})

    conversation_tokens = response.usage.input_tokens + response.usage.output_tokens
    if conversation_tokens > COMPACT_AT_TOKENS and KEEP_TURNS < turn < len(QUESTIONS):
        split = -2 * KEEP_TURNS
        older, recent = history[:split], history[split:]
        summary = client.beta.messages.create(
            model="claude-opus-5-6",
            max_tokens=16000,
            system=SYSTEM,
            betas=["compact-2026-09-04"],
            messages=older,
            compaction={"type": "summarize"},
        )
        if summary.stop_reason == "compaction":
            history = [{"role": "assistant", "content": summary.content}, *recent]
```

**Step 1: send the beta on both calls.** The summarizing call and the ordinary calls that carry the summary each pass `betas=["compact-2026-09-04"]`.

**Step 2: measure the conversation.** Add output tokens to input tokens, since the reply just received becomes part of the next request. Set `COMPACT_AT_TOKENS` near your real input budget; 2000 is low so that a short conversation compacts.

**Step 3: confirm there is something to summarize.** `KEEP_TURNS < turn` guarantees more turns exist than are kept, which prevents an empty `older` list.

**Step 4: split by turns.** One turn is a `user` message and its `assistant` reply, so two turns are four messages and `split` is -4. The `recent` list begins with a `user` message.

**Step 5: swap on success.** Replace `history` only when `summary.stop_reason` is `"compaction"`, placing the summary content in an `assistant` message ahead of `recent`.